**`disableEssentialTelemetry`**

`disableEssentialTelemetry` is a managed-configuration key in Claude Desktop on third-party (3P). Set to `true`, it turns off crash, error, and performance reporting to Anthropic. Those reports contain diagnostic metadata and never include prompt or response content. The key doesn't apply to a deployment that runs every session on a server and none on the device, because in that case the app sends Anthropic no such reports anyway. It also has no effect on how the inference provider handles conversations.